**Finding where safeguards data for a Workspace goes**

Anthropic's safeguards systems retain data for a Workspace, and its destination is expressed through one of the nested attributes `external`, `internal` or `none`. If the setting was changed recently, the change might not be in effect yet. In the `anthropics/anthropic` Terraform provider, once `betas` includes `efs-2026-10-01`, the `anthropic_beta_workspace` data source reports this destination as `inference_data_privacy.safeguards_storage`.

```hcl
data "anthropic_beta_workspace" "ws" {
  workspace_id = var.workspace_id
  betas        = ["efs-2026-10-01"]
}

locals {
  destination = data.anthropic_beta_workspace.ws.inference_data_privacy.safeguards_storage
}
```